"You can't safely automate what you don't understand" is the principle that Anthropic's Spotify case study attaches to the company's groundwork for automated code changes. Thousands of Spotify repositories continually need dependency updates, configuration changes, framework upgrades and language modernization. To keep that sprawling ecosystem manageable, Spotify standardizes how components are built and makes ownership clear, and the tool it uses for this is an internal developer portal (IDP) it built itself, named Backstage.